"It works on our Amazon Bedrock setup and fails everywhere else." That bug report comes from a property-management firm whose agent operates an old desktop booking program on screen. The team had just moved it from Claude Opus 5 to Claude Fable 5.2.

The agent declares the earlier computer use tool, `computer_20251124`. Claude Opus 5 accepts that tool when its beta header is sent. Claude Fable 5.2 returns a 400 error for it on every platform except Amazon Bedrock, which explains the pattern in the report. Claude Mythos 5.2 has the same rule.

The repair has two parts. First, declare the computer use toolset, `computer_toolset_20260801`, in place of `computer_20251124`. Second, update the agent loop so that it works with the toolset, since swapping the name alone leaves that step undone.